Streaming changes when an application learns whether a Claude refusal can be redeemed on another model. The credit token and its companion flag come near the end of the stream, so a client has to keep reading until then. With the Claude API's fallback credit beta, the two values are `stop_details.fallback_credit_token` and `fallback_has_prefill_claim`, and the event that carries them is the final `message_delta`.